A rotation student has run the lab's mapping function and cannot find the low-dimensional embedding in the returned object. She looked under `X_scVI` and nothing was there.

The key depends on the model type. In `map_query_to_reference`, the pipeline function from the scArches guide in the scvi-tools skill of Anthropic's bio-research plugin, the latent representation goes to `obsm["X_scANVI"]` for scANVI models and to `obsm["X_scVI"]` for scVI models. The default `model_type` is "scanvi", so a default run writes `X_scANVI`. The function then builds the neighbor graph on that same key and computes a UMAP:

```python
rep_key = "X_scANVI" if model_type == "scanvi" else "X_scVI"
adata_query.obsm[rep_key] = query_model.get_latent_representation()

sc.pp.neighbors(adata_query, use_rep=rep_key)
sc.tl.umap(adata_query)
```

Because the UMAP is already computed, she can plot the returned AnnData straight away with `sc.pl.umap`.